Every week a construction firm's office manager digs through messages and meetings to update a status table by hand, and he wants the digging done for him while keeping a say over what gets recorded. Betty Woods, Scaled Success Lead for Global Programs at Miro, built such a workflow in Claude Cowork to track her team's projects. As she described it to Anthropic, a scheduled task runs every Friday morning. Cowork pulls context from the week's Slack DMs, emails, calendar and chat sessions and suggests updates for a Miro table. Woods spends a few minutes reviewing the suggestions, and Cowork then pushes the updates directly to the board. She said she took the step of automating it because Cowork integrates directly with Miro.